An admin can switch off web search or web fetch for a whole organization, and the switch reaches into Claude Managed Agents sessions. The agent's calls to the disabled tool (`web_search` or `web_fetch`) are answered with error results while the session keeps going. When such errors appear and the agent's own tool configuration looks correct, check the organization's settings on the Capabilities page of the Console, found at `https://platform.claude.com/settings/capabilities`.